A developer who has finished a change often still has to open a pull request, get a review, answer feedback, and fix failing checks. Claude Code covers those chores with one command. It creates the pull request when the branch has none, puts Claude to work reviewing the change, and keeps Claude working on feedback and failing checks so the change moves toward being mergeable. That command is `/ship`.